Dmitri, a release engineer at a deployment tooling vendor, wants to stop shipping his release checklist separately and deliver it straight from the server his customers already connect to. The checklist is a Claude Code skill that currently lives in a plugin, and it uses both the `allowed-tools` field and `!` commands.

Moving it would drop support for those two features. In Claude Code, the `allowed-tools` field and `!` commands can be used in a plugin skill, but not in an MCP skill, meaning a skill served from a Model Context Protocol (MCP) server. Other features are unsupported in MCP skills as well, so he should check before serving any skill.

Since Dmitri's checklist is the same for every customer, the plugin is the right place for it anyway. Customers who connect to his server need the plugin too in order to get it.